**Q: Checking before I write this config: with `anthropic_skill` I have to list every file in the skill, even the ones I haven't changed. Is that so?**

Yes. Every file must be declared, because a new version of the skill contains only the files declared in the configuration. A file with no declaration is not part of the new version.

In the Anthropic Terraform provider, each file of an `anthropic_skill` resource gets its own `file` block, and the schema types `file` as a Block Set. All the files go in one top-level directory, with `SKILL.md` at its root. The provider's example follows this layout with two blocks, whose paths are `sql-style/SKILL.md` and `sql-style/conventions.md`.